Permissions and audio routing are the two areas singled out for explicit diagnostics when integrating Zoom's Meeting SDK into an iOS app. Adding them is the fourth and last item in a list whose earlier items deal with the default UI join path, host-start and advanced features, and custom UI. The recommendation comes from the Zoom plugin's Meeting SDK iOS Guide in the GitHub repository anthropics/knowledge-work-plugins.